**A 400 that no longer catches bad model names**

Some Claude Enterprise integrations count on a failed request to reveal a wrong model name in a filter, because the legacy usage and cost reports answer such a request with a 400. After switching to the beta Usage and Cost Analytics API, that check disappears: the unknown name selects no data and raises nothing. Zero rows for a model may therefore mean a misspelling, so the values passed in `models[]` are worth checking first.